Effort is a setting to raise when Claude leaves a tool result behind too quickly. It is one remedy under interleaved thinking, the feature that lets a model such as Claude Opus 5 reason after a tool returns and before it makes the next call or answers; a line in the system prompt is the other. A step without thinking isn't always a fault, as Claude often skips it when the following call is obvious.